Elena, a contractor, trusted her top-level `clients` folder, and the project she works on sits below it. A stopped reviewer session came back when Claude messaged it, but without its role's instructions or tools.

Folder trust is the cause. In Claude Code's experimental agent teams (`CLAUDE_CODE_EXPERIMENTAL_AGENT_TEAMS=1`), a lead session coordinates teammates, and an in-process teammate, viewed through the agent panel, is brought back when Claude messages it after it stops running. If its subagent definition came from a project's `.claude/agents/` directory or an `--add-dir` directory, Claude Code re-applies it only when you've trusted the folder the agent file is in. Trusting a parent folder doesn't count.

Until Elena trusts that folder, the reviewer returns with none of the definition's tools or instructions, keeping only the tools Claude Code adds to every in-process teammate.